`limit` (`Limit` in the C# and Go SDKs) sets the page size on list endpoints of the Claude Tag API, which is in beta for Claude Enterprise organizations. Its default is 20, and any list answers `400` when the value falls outside 1–100. Ordering is fixed: results are sorted by `created_at` with the newest first, and the API provides no alternative order.